Undercutting the current best on price is only half of what a challenger needs in an eval-driven Claude cost search. During a measured migration on a frontier-hard eval, a higher tier running at medium effort held the lead as incumbent. A challenger one tier lower, at that same effort, cost less to run but scored far short of passing, so no replacement happened. That cheaper, failing challenger was the mid tier's medium cell of the model × effort grid.